At least 30 days is the span of logs that Anthropic recommends holding for Claude Models on Google Cloud (Google managed). That history supports two jobs: understanding your own activity and investigating possible misuse. You can collect it without exposing content, because enabling the relevant service does not grant Google or Anthropic access to what is logged. The service that captures prompts and completions is Agent Platform's request-response logging.